A model selection audit is a periodic check, recommended for Claude Enterprise admins, of which models users are actually choosing. The admin compares real usage with the organization's defaults, the models that new conversations start with. If the two are far apart, the next step is to check whether the model guidance given to users is landing. The audit is meant to be repeated from time to time, since model choice has a direct and significant impact on spend.